**Q: Someone told me UST shaved maybe 10 or 20 percent off chip validation time with Claude and considers the job finished. Accurate?**

No, on both counts. The UST case study on claude.com reported that UST cut chip validation cycle time by 50–70%. The gain came on UST's hardware validation platform, where Claude Code running Opus 4.8 reads chip schematics directly, then generates and runs regression tests to check downstream effects. UST does not treat that reduction as the end point either, since the case study says UST's goal is to make its pipeline even faster. The case study also listed standard validation turnaround as falling from 4 days to 2 days.